`/domino-app-init` is a command in the Domino Data Lab plugin for Claude that initializes a new Domino-ready web application. Four framework options are named in the marketplace listing: Vite+React, Streamlit, Dash, and Flask. As part of the setup, the command configures proxy-compatible settings and the `app.sh` file for the new application.

```
/domino-app-init
```